Windsor.ai for E-commerce, a plugin in the Claude marketplace, lets users put questions about their online business to Claude. According to its listing, the topics include sales, orders, average order value, top products and stock. Three topics are tied to a single platform: Amazon sales by ASIN (Amazon's product identifier), product issues in Google Merchant Center, and revenue in Klaviyo.